Sheet-music files for a community orchestra are converted by an agent, and its author prefixes every shell command with the same `cd` and `export` lines out of worry that each step begins from nothing. That repetition isn't needed when the bash tool on the Claude API is implemented as intended.

With the bash tool (`bash_20250124`), Claude requests commands and the application runs all of them in one live bash process, called the session. State persists within that session. A changed working directory, an environment variable, or a file that a command created is still there for the next command. Claude could send these inputs in two separate tool calls:

```json
{"command": "cd scores && ls *.xml > todo.txt"}
```

```json
{"command": "cat todo.txt"}
```

The second call finds `todo.txt` because it runs in the same process, still inside `scores`. A restart clears the working directory and environment variables.